**Field notes: checking SPIRE tokens on bare-metal hosts before Claude API federation**

Our batch machines run SPIRE Agent without Kubernetes. Each service needs a JWT-SVID, the signed token holding its SPIFFE ID, that Anthropic's Workload Identity Federation will accept. These notes cover three things that came up.

**The account matters.** My first fetch, from an ordinary login shell, printed `no identity issued`. The SPIFFE Workload API attests whichever process calls it, and my shell was unattested, which is the most common failure at the verify step. On a VM or bare-metal host, the command has to run as the user or process that matches the registration entry's `unix:` selectors. The Kubernetes equivalent is to run it inside a pod that satisfies the entry's selectors and has the agent socket mounted, for example through `kubectl exec`.

**The SPIRE version matters.** On hosts with the `-output` flag, this fetched and decoded the token:

```bash
spire-agent api fetch jwt \
  -audience https://api.anthropic.com \
  -socketPath /run/spire/sockets/agent.sock \
  -output json \
 | jq -r '.[0].svids[0].svid' \
 | jq -rR 'split(".")[1] | gsub("-";"+") | gsub("_";"/") | @base64d | fromjson'
```

JSON output is an array of two elements, the SVID response and the bundle response, which explains the leading `.[0]`. Some hosts had a version lacking `-output`. There the command prints a labeled block, and piping it through `awk '/^[[:space:]]*eyJ/{print $1; exit}'` isolates the token line.

**The ID layout matters.** The decoded `sub` followed `spiffe://<trust-domain>/host/<hostname>/<service>`, a common scheme for VM and bare-metal workloads. Our draft federation rule assumed `spiffe://<trust-domain>/ns/<namespace>/sa/<service-account>`, the default that spire-controller-manager's `ClusterSPIFFEID` resource emits. Operators define these paths, so I rewrote `subject_prefix` to follow the scheme in our own registration entries.